# Lecture notes: why a Claude text editor repair takes more than one request

**The setup.** An application calls the Messages API with `claude-opus-5-6`, lists the text editor tool in `tools`, and passes along a user's complaint about a syntax error in `primes.py`. The tool is client-side, which means that the application does all reading and writing.

**Stage one: a pause.** In this example the first response from `claude-opus-5-6` contains no fix. It has `"stop_reason": "tool_use"` and a block asking to `view` the path `primes.py`. Of the four commands, `view` is the one that reads; `str_replace` edits existing text, `insert` adds text at a chosen location, and `create` writes a new file.

**Stage two: the application answers.** It reads the file and makes another request with an unchanged `tools` list. The conversation now has three entries in this order:

1. the original `user` prompt;
2. the `assistant` turn, with its `text` block and its `tool_use` block;
3. a `user` message holding the `tool_result` block with the file's contents.

**Stage three: the edit.** Having seen that line 19 lacks a colon, the model requests a replacement:

```json
{
  "command": "str_replace",
  "path": "primes.py",
  "old_str": "    for num in range(2, limit + 1)",
  "new_str": "    for num in range(2, limit + 1):"
}
```

**How the stages connect.** The text in `old_str` must be identical to what the file contains, down to spaces and indentation. The four leading spaces above are part of the match, and they mirror the line returned in stage two. `new_str` supplies what replaces the matched text, here the same line with its colon.